"The rate you gave" is how a typed commercial rate is referred to everywhere in a reply except one spot: the approval draft, where it appears once for checking and is saved only after the plant says yes. This applies to rates supplied in `onboarding` step 10 or a step 10 update, provided the rate is not already set as an environment variable. Unlike a pasted credential, such a rate is kept, because it answers a question that onboarding asked. The distinction belongs to the Claude for Manufacturing plugin.